`computer-use-demo/CONTRIBUTING.md` is a file in Anthropic's GitHub repository `anthropics/claude-quickstarts`. It outlines the process and guidelines for contributing to the Computer Use Demo quickstart, from development setup and coding standards to testing, commits and pull requests. Its Code of Conduct asks contributors to be respectful and constructive in all interactions, and states the project's aim of maintaining "a welcoming and inclusive environment for all contributors."